When a Claude API harness on a preserved-thinking model, such as Claude Fable 5.2, loses earlier reasoning, the developer has to learn what changed between one request and the next. A `thinking` block stays valid only while the system prompt, tool set and messages before it match what produced it. Two approaches locate the change: comparing consecutive request bodies, with differences labelled in the terms the API uses, and grepping the codebase for common culprits. The script `prefix_diff.py` does the first, and its `--scan` option does the second.